A filled bar with white lettering turns into a black block on a photocopier. To avoid that, Claude is instructed to put titles and table headers on printable lesson pages in dark text. Two size rules accompany this one: 12 point is the minimum for body text, and a writing space's label matches the size of its question. All three rules belong to `k12-lesson-differentiation`, one of the agent skills included with Claude for Teachers and kept in anthropics/k12-teacher-skills.